The comparable-companies step of the initiating-coverage skill's Task 3 valuation workflow, in Anthropic's anthropics/financial-services repository, converts enterprise value (EV) into a per-share figure. It starts with the EV implied by the median peer multiple, subtracts net debt (debt minus cash) to reach implied equity value, and divides by shares outstanding. The made-up example reads:

```
Implied EV (Median)        $7,590M
- Net Debt                 ($450M)
= Implied Equity Value     $7,140M

Shares Outstanding         100M
Implied Price/Share        $71.40
```